An engineer on a travel-guide site has divided the work among three agents in one Claude Managed Agents (beta) multiagent session. A fetcher reads the web, a writer edits destination files, and a lead hands out tasks. Since the writer never opens a webpage, she plans to let its tools run unchecked.

Web text can still reach the writer. The fetcher builds its results from untrusted pages, and the lead can pass that text along in a task. Each writer tool should therefore keep a `permission_policy` of `auto` or `always_ask`, the latter meaning a person approves every call. For example, an entry in the toolset's `configs` list in Python:

```python
{"name": "write", "enabled": True, "permission_policy": {"type": "always_ask"}}
```

Data can also leave through the fetcher. It can send some of what it reads to sites on its `web_fetch` list, and to the search provider inside its queries.